A school district's IT coordinator decides Claude should stop reading web pages altogether. He deleted the line that sent page reads through the district's server, but Claude still pulls pages in. In Claude Desktop on third-party (3P), the deleted line in the `managedMcpServers` entry was:

```json
"replacesBuiltinTools": { "WebFetch": "fetch_page" }
```

Removing only `replacesBuiltinTools` isn't enough, because Claude can still call `fetch_page` like any other MCP tool. Turning Web Fetch off takes two steps. First, list `"WebFetch"` in `disabledBuiltinTools`. Second, either remove the server's entry from `managedMcpServers`, or set the fetch tool to `"blocked"` in that entry's `toolPolicy`. The first step alone wouldn't work with the routing in place, because sessions that use the server's tool keep Web Fetch despite that entry.